**Escalation thresholds for the Access Transparency transparency log**

The Access Transparency transparency log (beta) has three time limits after which a delay becomes a problem:

- **Pending event:** `axt-verify`, Anthropic's verifier, fails it with exit status `1` once it has been pending 24 hours since a run first saw it. Pending means its index lies beyond the latest published checkpoint.
- **Missing inclusion proof:** escalate if it is still unavailable a day after the event was served.
- **Endpoints returning `404`:** escalate when this lasts more than a few days after the Activity Feed first shows an Access Transparency event, with or without `transparency_log_leaf_index`.